**Typing a value as an SDK error, or importing a package manifest**

TypeScript code sometimes needs to name one of the Anthropic client's error classes in a type position, such as a parameter annotation, and sometimes needs to import the `package.json` file that ships with an SDK package. Support for both was added on 2026-12-09, with the import working from each package. The Anthropic TypeScript SDK release responsible was 1.19.0.